Stage 1 (Default Attack Surface Reduction) of the Claude Security plugin's attack-surface-analysis skill tells Claude to stop before it publishes or reports anything. Upstream contact, vulnerability reports and public patches are sent by the user, not by Claude. The patches for the reachability gates are left under the stage's `gates/` directory for the user, and Claude's report is the writeup.